**Diagnosing a plugin skill that ordinary requests don't trigger**

Suppose a user in Claude Code asks in plain words for something a plugin skill handles and Claude ignores the skill, even though typing its `/<plugin>:<skill>` command runs it. Look first for the line `disable-model-invocation: true` in the skill. If it's absent, compare the skill's description with the way people phrase their requests, since a mismatch is the second cause. The last thing to rule out is a truncated description that has lost the keywords Claude matches on.